**Q: My repository pushes to a remote that isn't named `origin`. I assume Claude Code's `/commit-push-pr` only auto-allows pushes to `origin`?**

That stopped being the case in Claude Code 2.1.206. Since that version, `/commit-push-pr` auto-allows `git push` to the repository's configured push remote in addition to `origin`. The configured push remote means the one in `remote.pushDefault`, or the sole remote when only one is configured.

The same release added a confirmation elsewhere in git handling. `EnterWorktree` now asks before entering a git worktree that lies outside the project's `.claude/worktrees/` directory.